Updates to `injection_location` merge one field at a time. The object belongs to environment variable credentials in Claude Managed Agents vaults (beta), and its booleans `header` and `body` say which parts of an outbound request receive the secret. Sending `{"body": false}` turns off body substitution and keeps `header` as it was, although an update that would disable both locations returns a 400 error. A running session picks up the change as it would a secret rotation: its credentials are re-resolved with no restart, and subsequent outbound requests use the updated locations.